To steer Claude's web search toward or away from a site, write the site as `example.com`, or as `example.com/blog` to include a path, leaving off any scheme such as `https://`. Then pick one approach per Claude API request, an allowlist or a blocklist, because supplying the two together returns a 400 error. The allowlist field on the web search tool is `allowed_domains`, and the blocklist, shown here, is `blocked_domains`:

```json
{
  "type": "web_search_20250305",
  "name": "web_search",
  "blocked_domains": ["example.com"]
}
```